# Design note: a nightly health job for a remote MCP server

**Goal.** Each night, a shell job uses the MCP Inspector CLI (`mcp-inspector --cli`) to report whether a Model Context Protocol server at `$URL` responds, whether it performs acceptably, and which of its tools have a UI.

**Decision 1: branch on exit codes and avoid parsing messages.** The CLI assigns a stable code to each failure class and writes a single JSON error line to stderr. The job captures stderr in `err.json`, handles `3` (authentication) and `4` (unreachable) by name, and prints the error object for all other codes.

```bash
if out=$(mcp-inspector --cli "$URL" --transport http --method tools/list 2>err.json); then
  echo "$out"
else
  case $? in
    3) echo "needs auth: run the web inspector once to sign in" ;;
    4) echo "server unreachable" ;;
    *) jq .error < err.json ;;
  esac
fi
```

**Decision 2: give the load test a limit.** A completed `--load` run exits `0` whatever its error rate unless a threshold or baseline is set. The job therefore sets a p99 latency ceiling, and a breach prints the summary and exits `10`.

```bash
mcp-inspector --cli "$URL" --transport http --method tools/call --tool-name get_weather \
  --load --load-requests 200 --load-max-p99 500
```

`--load-max-error-rate`, `--load-max-p50`, `--load-max-p95` and `--load-min-throughput` behave the same way. To compare against a saved run, `--load-baseline` with `--load-max-regression` also exits `10` when the new run is worse.

**Decision 3: discover UI tools from the server.** A tool with a UI is one that has an MCP App. The job asks the server with `--app-info` and uses the resulting names as its smoke-test list.

```bash
mcp-inspector --cli "$URL" --transport http --method tools/list --app-info \
 | jq -r 'select(.hasApp) | .toolName'
```